The oss-review skill of the ip-legal plugin, in Anthropic's claude-for-legal GitHub repository, includes a copyleft-trigger analysis, which asks whether a license's copyleft obligations apply to the way the code is deployed. When that analysis turns on a contested question, the skill tells Claude to flag it for attorney review and to surface the factors cutting both ways. It names three such questions: AGPL's "interacts over a network," GPL-3.0's "conveying," and the scope of LGPL linking.